A freelance web developer writing her first Claude Code agent wonders what actually makes one start dependably. Her draft is full of sample dialogue between a user and an assistant.

The plugin-dev agent triggering guide in anthropics/claude-plugins-official ends with a one-sentence answer: "Reliable triggering comes from prose descriptions of the situations an agent should respond to." Triggering here means the agent being dispatched when it is needed. The guide marks transcript-shaped examples as "do not use" because they mix a turn-marker shape into the agent file.

She replaces the dialogue with third-person description, modeled on the guide's good example: "The user has just implemented a feature (often spanning several files) and asks whether everything looks good. Run a review of the recent diff and report findings." A short prose summary goes in `description:`, and the full scenarios go under "When to invoke".